**Review of a recovery change: Argo CD Application for a replacement MCP tunnel**

An engineer submitted a change to bring back a Claude Enterprise MCP tunnel after a compromise. The old tunnel is archived, its stack is stopped, automated sync is off, and the Owner has created the new tunnel. The old tunnel did not carry the "This is a beta tunnel" banner, so the team keeps its Helm values. The change updates `tunnel.id` and `tunnel.domain` and renames the Application.

**The connect token is missing.** Updating the ID and domain is correct, but reused values need a third edit before installation. Set `tunnel.connectTokenSecret` to the Kubernetes Secret that holds the new connect token.

**The rename is unnecessary.** Edit the values in the existing Application and leave its name alone. With the stack stopped, the name is safe to reuse.

**`setup.skip` is not handled.** Write down its present value, then set:

```yaml
setup.skip: false
```

After the first sync that succeeds, return the setting to the recorded value and turn automated sync back on.

**Confirm that the cleanup covered every Secret.** The incident notes mention deleting only `mcp-tunnel`, which holds the certificate authority (CA) and server certificate stored by setup. Run `kubectl -n mcp-tunnel get secrets` and look for `tunnel-connect` (connect token), `tunnel-setup` (setup token), `tunnel-ca` (your own CA), and `tunnel-tls` (your own server certificate). Names differ if a connect token or your own CA was replaced.

**Check for a failed setup Job.** If one remains, remove it with the command below. If an object stays, strip its `argocd.argoproj.io/hook-finalizer` finalizer, for example through `kubectl edit`.

```bash
kubectl delete job,sa,role,rolebinding,netpol -n mcp-tunnel \
  --field-selector metadata.name=mcp-tunnel-setup
```